**Postmortem: a dashboard that read a dream's output too early**

*Background.* An operations dashboard, written with the Python SDK, lists dreams in Claude Managed Agents. A dream is an asynchronous job, in research preview on the Claude API, that reads a memory store and past session transcripts and produces a reorganized memory store.

*Symptom.* The dashboard crashed now and then on these lines:

```python
dream = client.beta.dreams.retrieve(dream.id)
if dream.status == "running":
    first_output = dream.outputs[0]
```

*Cause.* The author treated `running` as proof that an output store existed. The workflow first has to clone the input store, and the output store ID shows up in `outputs` (`Outputs` in C# and Go) shortly after the dream starts running, once that clone is done. During the gap the array can be empty, so indexing into it fails.

*A second bug found during review.* Newly created dreams were displayed as broken because so many fields were blank. Those blanks are normal. The create call returns a `type: "dream"` resource with a `drm_` ID and `status: "pending"`. It has `outputs: []`, and `session_id`, `ended_at`, `archived_at` and `error` are null. All four counters in `usage` (`input_tokens`, `output_tokens`, `cache_read_input_tokens`, `cache_creation_input_tokens`) start at 0. The model column also rendered badly: the request had sent the string `"claude-opus-5-6"`, while the resource returns the object `{"id": "claude-opus-5-6"}` next to the echoed `inputs` and `instructions`.

*Impact on data.* The agent's memory was unaffected by the dreams. A dream never modifies its input store and writes to a separate output store, which the team can review and discard.

*Fixes.* The dashboard now checks that `outputs` is non-empty before reading it, shows null fields on a pending dream as expected, and reads the model name from `id`.